Picking 1-3 areas to investigate or invest in, and revising priorities when the numbers show something new, is the intended result of a session that runs 30-60 minutes once a month. The product team and key stakeholders get there by asking whether newer cohorts perform better, how recent launches are being adopted, and whether user segments diverge. They also read month-over-month trends on the complete scorecard of L1 health indicators and compare progress with the quarter's OKR (Objectives and Key Results) targets. Anthropic's product-management plugin, in its metrics-review skill, names this the Monthly Metrics Review.